A freelance reporting consultant serves clients on four different databases, and every report she builds stamps today's date or the current time at the top. She keeps mixing up which name works where and whether it takes parentheses. The sql-queries skill in the Data Analyst plugin of Anthropic's knowledge-work-plugins repository lists these functions by dialect. PostgreSQL writes `CURRENT_DATE` and `CURRENT_TIMESTAMP` without parentheses and adds `NOW()`. Snowflake and BigQuery write both with parentheses, and Snowflake also lists `SYSDATE()`. Redshift's entry has `CURRENT_DATE`, `GETDATE()` and a bare `SYSDATE`, which appears there without the parentheses that Snowflake's version carries.

```sql
-- PostgreSQL
CURRENT_DATE, CURRENT_TIMESTAMP, NOW()

-- Snowflake
CURRENT_DATE(), CURRENT_TIMESTAMP(), SYSDATE()

-- BigQuery
CURRENT_DATE(), CURRENT_TIMESTAMP()

-- Redshift
CURRENT_DATE, GETDATE(), SYSDATE
```